"Set the bedroom to 19 degrees," a user tells a smart-home assistant built on Claude Opus 5.6. The bedroom thermostat is offline, so the app's `set_temperature` function throws an exception. The developer's code catches it and sends back an empty result, which carries no sign that anything went wrong.

The Claude API has a field for this case. When a user-defined tool (a function that the app executes itself) fails, the app still returns a `tool_result`, sets `"is_error": true` on it, and includes an informative error message, for example: "Bedroom thermostat is offline; hallway and kitchen thermostats are reachable."

Given a result marked this way, Claude Opus 5.6, like Claude models in general, will typically acknowledge the error and either try a different approach or ask for clarification. Here that could mean asking whether to adjust the hallway thermostat instead.